A freelance designer delivered one square image for a restaurant's ad campaign. The owner now wants it to run in the scrolling feed, in Stories and in Reels, and the designer suspects the same crop won't suit all three.

Her suspicion matches the premise of `meta-ads-creative-placement-qa`, a skill in the Meta Ads Skills - Automations.app plugin in the Claude marketplace. The skill plans and QAs (quality-checks) Meta creative variants for feeds, Stories and Reels, and it works without assuming that one crop or format works everywhere. It thus covers two stages of her job: planning which variants to make for those placements, and checking the variants once they exist. The plugin comes from Automations.app and is installed from its listing with "Add to Claude".